Retrieving the following page of RBAC Group members from the Claude API requires a token for the `page` query parameter, and that token comes from the response already in hand. The field that supplies it may hold a string or may be null, so client code should allow for both. In the beta List RBAC Group Members response, this field is `next_page`. The RBAC Groups API that includes the endpoint is offered to Claude Enterprise organizations alone.